**Lab exercise: building filtered Activity Feed queries with curl**

In this lab you narrow the Activity Feed, the part of Anthropic's Compliance API that returns an organization's authentication, chat, file, project, administrative, and platform activity in reverse chronological order.

**Exercise 1: the baseline.** Fetch the single newest activity with no filter.

```bash
curl --fail-with-body -sS \
  "https://api.anthropic.com/v1/compliance/activities?limit=1" \
  -H "x-api-key: $ANTHROPIC_COMPLIANCE_ACCESS_KEY" \
  -H "anthropic-version: 2026-10-21"
```

If you work on Claude Platform on AWS or Claude Models on Google Cloud (Anthropic managed), swap in that platform's base URL and credentials instead of a key.

**Exercise 2: a closed time window.** Return only May 2026. Time bounds are dotted sub-parameters of `created_at`: `created_at.gte`, `created_at.gt`, `created_at.lte`, and `created_at.lt`. Pair `created_at.gte=2026-05-01T00:00:00Z` with `created_at.lt=2026-06-01T00:00:00Z`.

**Exercise 3: two activity types.** The feed produces hundreds of distinct types. Select two of them by repeating `activity_types[]`, once per value, and keep the window from exercise 2.

```bash
curl --fail-with-body -sS -G \
  "https://api.anthropic.com/v1/compliance/activities" \
  --data-urlencode "activity_types[]=claude_chat_created" \
  --data-urlencode "activity_types[]=claude_file_uploaded" \
  --data-urlencode "created_at.gte=2026-05-01T00:00:00Z" \
  --data-urlencode "created_at.lt=2026-06-01T00:00:00Z" \
  -H "x-api-key: $ANTHROPIC_COMPLIANCE_ACCESS_KEY" \
  -H "anthropic-version: 2026-10-21"
```

**Exercise 4: name the remaining filters.** Activity type and time are two of the four dimensions. The others are actor and organization, written `actor_ids[]=...` and `organization_ids[]=...`. They follow the same array-bracket syntax, with the parameter repeated for each value. Note that a request filtered by `organization_ids[]` omits activities that belong to an account.